`do_POST` does all the work in this Python starter for Inference hooks (Claude Enterprise only), where Anthropic asks your AI security server for verdicts. It drains the body first, since transcripts can be megabytes, and then returns an allow verdict. Setting `protocol_version` to `"HTTP/1.1"` keeps the connection open between verdicts. Signed and unsigned requests are allowed alike, so add signature verification before enforcing.

```python
from http.server import BaseHTTPRequestHandler, ThreadingHTTPServer


class VerdictHandler(BaseHTTPRequestHandler):
    protocol_version = "HTTP/1.1"

    def do_POST(self):
        self.rfile.read(int(self.headers.get("Content-Length", 0)))
        verdict = b'{"action": "allow"}'
        self.send_response(200)
        self.send_header("Content-Type", "application/json")
        self.send_header("Content-Length", str(len(verdict)))
        self.end_headers()
        self.wfile.write(verdict)


ThreadingHTTPServer(("", 8000), VerdictHandler).serve_forever()
```